A crochet pattern converter built on Claude uses no tools and never searches the web, but its eval table shows columns of zeros for both. What the developer actually measured, the number of pattern rows per answer, appears nowhere.

The full viewer in the `/claude-api build-eval` layout draws default performance columns from `results.jsonl` keys that it matches by exact name: `latency_s`, `tool_calls`, `web_searches` and `usage`. Within `usage` it expects `input_tokens`, `output_tokens`, `cache_read_input_tokens` and `cache_creation_input_tokens`. A key that the runner didn't track shows as zero.

When a flow skips some defaults or has different meaningful per-case fields, the fix is a `perf_fields` list in `.claude/hillclimb/<flow>/_state.json`. The developer declares there the fields that were measured, including the pattern row count, and the table shows those values in place of the zeros.